**I want one middleware to have the final look at the response**

*With the Anthropic Python SDK, should I put it last in the list? That seems like the natural place.*

Put it first. Middleware runs in registration order, and each one wraps the next, so the order reverses on the way back.

```python
client = Anthropic(middleware=[logging_middleware, timing_middleware])
```

"Before" code is whatever precedes `call_next(request)`, and "after" code is whatever follows it. With the list above, execution goes:

1. Logging "before"
2. Timing "before"
3. Timing "after"
4. Logging "after"

The logging middleware, registered first, sees the request earliest and the response last. A middleware at the end of the list gets the response ahead of all the others.